**How can I tell that a run came from the cron schedule, and which scheduled time it belongs to?**

Check `trigger_context` on the run object. In the response of List Deployment Runs (`GET /v1/deployment_runs`, a beta Managed Agents endpoint on the Claude API), a run fired by the deployment's cron schedule has `"type": "schedule"` and a date-time named `scheduled_at`:

```json
{
  "scheduled_at": "2019-12-27T18:11:19.117Z",
  "type": "schedule"
}
```

`scheduled_at` is the UTC instant at which the cron expression matched in the configured timezone, before jitter is applied. At most one run is recorded for each pair of `deployment_id` and `scheduled_at`. A run started by creating a session directly against the deployment has `"type": "manual"` instead.